The upgrade finished a week ago, and only now does a developer at a sheet-music publisher realize a step was missed. The team had once rotated a possibly leaked encryption key for self-hosted Claude Managed Agents, but never replaced the key that signs workers' tokens. Someone with the earlier encryption key and an old backup could still sign them.

The replacement also works after an upgrade. Stop running work, make sure every server has stopped, delete the `worker_token_key` row from `store_config`, and start the new release again, which creates another key.

On Docker Compose, do everything from the running stack's directory. Stop the server with `docker compose stop cma-server`, then pipe in the SQL:

```bash
echo "DELETE FROM store_config WHERE key = 'worker_token_key';" \
  | docker compose exec -T postgres sh -c 'psql -U "$POSTGRES_USER" -d "$POSTGRES_DB"'
```